First a 401, then a 403: a developer at a toy manufacturer hit both in one afternoon while wiring staff Claude course records into a team wiki.

Both errors point at the key. Reading Claude Academy enrollments with `GET /v1/organizations/academy/enrollments` takes an active Enterprise Admin API key, sent in full. The 401 came from a Console Admin API key, which doesn't work here. A Developer API key, a disabled or deleted key, or a key that was only partly sent gets the same 401.

After switching to an Enterprise Admin API key, the developer saw a message of this form:

```text
403 Missing required scopes. Got: {scopes} Needed: {scopes}
```

That key lacked the `read:academy` scope. The solution is to create a key with that scope and send the whole of it.